**Optional or nullable, and which timestamp format?**

*Writing a validation schema for Compliance API Security posture responses. Should fields like `setting_name` be optional? And can I assume microseconds on every time?*

Mark the fields as required, and make the ones that can lack a value nullable. The response includes every field every time. When `setting_name`, `current_value`, `desired_state` or `attestation` has no value, it arrives as `null` and the key is still there.

Microseconds are not guaranteed. A time such as `evaluated_at` or `attested_at` has either six fractional digits or none, so your format must accept both, and comparisons should happen after parsing. In Python:

```python
from datetime import datetime

def parse(t):
    return datetime.fromisoformat(t.replace("Z", "+00:00"))

parse("2027-02-09T09:00:02Z") < parse("2027-02-09T09:00:02.417305Z")  # True
```

Comparing those two values as raw strings gives the opposite answer.